**I own our Claude Enterprise organization. Where do I allow or block Claude from working between Excel, Word and the other Office apps for everybody?**

Go to Organization settings, then Products, then Office Agents, and turn "Let Claude work across apps" on or off. Organization owners on Team and Enterprise plans have this control, and it decides whether members can have Claude read from one Microsoft 365 app and make changes in another through the Excel, PowerPoint, Word, and Outlook add-ins. It is separate from the similarly named "Let Claude work across files" toggle, which sits in each add-in's own Settings, is per-device, and defaults to off on Team and Enterprise plans.